**Minimal call with the context editing beta**

*Short version please: what does a Python request to `claude-opus-5-6` look like with context editing enabled? I don't know the flag.*

Context editing is a beta feature, and its beta header value is `context-management-2025-06-27`. Notice that the string says "context-management", not "context-editing". In the Anthropic Python SDK, you create the message through the client's `beta` property and list that value in `betas`:

```python
from anthropic import Anthropic

client = Anthropic()

response = client.beta.messages.create(
    model="claude-opus-5-6",
    max_tokens=1024,
    messages=[{"role": "user", "content": "Hello, Claude"}],
    betas=["context-management-2025-06-27"],
)
```

Compared with a regular request, `model`, `max_tokens` and `messages` keep the same form. The changes are the `client.beta.messages.create` path and the `betas` list.